**Q: Our org is on legacy zero data retention. I select a workspace on the Data retention page, but no Encryption key option shows up. What gives?**

In a Claude Platform organization with legacy zero data retention (Legacy ZDR), the field stays hidden until you change the retention option. To attach a customer-managed encryption key (CMEK) in the Claude Console, first pick the workspace from the dropdown menu at the top of the Data retention page, then choose **Standard data retention**. The **Encryption key** setting appears at that point. Select your key and click **Save**. Legacy ZDR organizations have one extra step after saving: click **Accept** on the data retention terms. The attachment is permanent, so the key can't be removed from that workspace or replaced afterward.